**Finding out what each department spent last month**

Each month the finance team asks Dana, who administers her company's Claude apps gateway, what was spent and by which team. She has been assembling the answer by hand in a spreadsheet.

Claude Code 2.1.317 (November 3, 2026) added a cost report to the gateway's admin API:

```
GET /v1/organizations/analytics/cost
```

The report reads past spend over a date range in total, per developer, per day or per IdP (identity provider) group. The group view answers the finance team's question.

That view depends on a second addition in the same version: a daily record of each developer's IdP groups, which the cost report groups by. The record was added for gateways with `admin:` set, and it is kept for `admin.identity_retention_days`. Dana confirms that her gateway has `admin:` set and checks that retention value before she relies on the per-group numbers.